**Q: Which text editor tool command just reads, and what can I expect in its `path`?**

That's `view`. In Claude's text editor tool (`str_replace_based_edit_tool`), it handles two kinds of target. When `path` points to a file, `view` examines that file's contents, either all of it or a range of lines. When `path` points to a directory, `view` lists what the directory contains.

A file:

```json
{"command": "view", "path": "primes.py"}
```

A directory:

```json
{"command": "view", "path": "src/"}
```

Both inputs have the same shape, so your application decides which case it has, then reads the file or lists the directory and returns the output in a `tool_result` block. The optional `view_range` parameter, which limits the lines read, applies only to files.